**Loading a skill whose name breaks the specification**

A skill's `name` might run past 64 characters, or differ from the name of the directory that holds its `SKILL.md`. An Agent Skills client should respond to either with a warning and then load the skill. This is looser than the Agent Skills specification, which strictly constrains the field's character set, its maximum length and its match with the parent directory. The relaxation is intentional, because it improves compatibility with skills that were written for other clients. The approach is called lenient validation.